A Pydantic class named `APIResponse` can model the whole body of an API-ready answer for Claude's structured outputs, the feature that makes a response follow a JSON schema. It has four fields: `status` is a string, `data` is a `Payload`, `errors` is a list of `APIError` objects or `None`, and `metadata` is a `Metadata`. In the Anthropic Python SDK, the class goes to `client.messages.parse()` as `output_format`.

```python
from pydantic import BaseModel


class Payload(BaseModel):
    message: str


class APIError(BaseModel):
    code: str
    detail: str


class Metadata(BaseModel):
    request_id: str


class APIResponse(BaseModel):
    status: str
    data: Payload
    errors: list[APIError] | None = None
    metadata: Metadata
```